**What the Claude for Financial Advisors connectors cover**

The new connectors in Claude for Financial Advisors, Anthropic's suite for advisors, link Claude to tools advisors already use. They cover six kinds of systems that advisors rely on: the CRM, the custodian, portfolio reporting, financial planning software, estate tools and meeting capture. A connector lets Claude access a provider so that an advisor can work with a client's information in one place.